Skills in Claude Desktop for Claude for Government are reusable instruction sets that Claude loads for matching tasks, and they have three origins. The first is the user, who creates or uploads skills. The second is the administrators, who deliver plugins that have skills bundled inside, and those skills arrive with the plugin. The third is Claude Desktop itself, which ships with skills for common document tasks such as working with spreadsheets and presentations. Claude loads these shipped skills automatically when a task calls for them.